"Who uploaded this one, and what did they change?" a support lead at a ski resort asks about the lift-pass plugin, and the developer has been answering from a hand-kept spreadsheet. In a Claude Enterprise organization, the Plugins API already stores both answers on each plugin version, the fixed snapshot made by one upload.

`release_notes` holds the text sent with the upload, and claude.ai displays it in the version history. `created_by` identifies the uploader:

```json
"release_notes": "Adds the call-prep command.",
"created_by": { "type": "api_actor", "api_key_id": "apikey_01Nq9vN6rT2zH7uW4bX5mR8s" }
```

Six further fields share their names with fields on the plugin object: `display_name`, `description`, `manifest_version`, `content_scan`, `components` and `reach`. On the plugin they reflect the version members are served. On a version object they describe that version alone, so an old upload keeps its own description and component list.